When a browser task has to happen every day, week, month, or year, you don't need to start it by hand each time. Claude in Chrome, Anthropic's Google Chrome extension for Pro, Max, Ultra, Team, and Enterprise plans, can run your shortcuts (instructions you saved for reuse) automatically. The control is the clock icon, found in the extension panel's upper right corner, and the feature it sets up is called scheduled tasks.